**Our system prompt hasn't changed in weeks, but it stopped being read from cache the day we renamed a tool parameter. Aren't those two cached independently in the Claude API?**

No, the two share one prefix. Claude API prompt caching stores a request from its beginning, in a fixed order: `tools`, then `system`, then `messages`. Changing something at one level invalidates that level along with all the levels behind it.

Tool definitions are at the front of that order. Renaming a parameter modifies a tool definition, so the tools cache became invalid, and the system and messages caches went with it, even though their text stayed the same. Any edit to a tool definition has this effect on the entire cache.